Halfway through adding a second HTTP library, a backend developer at an event-planning assistant pauses. The rest of the client setup for Claude on Amazon Bedrock uses the Anthropic Python SDK, but one step has no matching method.

That step, in Enterprise Frontier Safeguards (EFS) onboarding, links an end customer's Bedrock project to its user profile. The SDK has no method for this beta endpoint, and it is sent as a custom request through the existing client, using an Organization Admin's credential:

```python
import os
import anthropic

client = anthropic.Anthropic()

profile_id = "uprof_011CZkZCu8hGbp5mYRQgUmz9"

link = client.post(
    f"/v1/user_profiles/{profile_id}/providers/aws/bedrock_workspaces",
    cast_to=object,
    body={
        "workspace_arn": "arn:aws:bedrock:us-east-1:123456789012:project/proj_abc123def456",
        "application_token": os.environ["APPLICATION_TOKEN"],
    },
    options={
        "headers": {"anthropic-beta": "user-profiles-bedrock-workspaces-2026-10-21"},
    },
)

print(link)
```

`workspace_arn` is the project's ARN exactly as AWS returned it, and `APPLICATION_TOKEN` holds the project's application token. The beta header travels in `options`.